**In Claude Code I drop my Skill into `.claude/skills/` and it works. Will my Messages API calls find it there too?**

That folder is the Claude Code mechanism, and the Claude API takes a different route. To use a custom Agent Skill (your own directory of instructions, with a `SKILL.md` file) on the Claude API, you create and upload it through the Skills API, which consists of the `/v1/skills` endpoints.

Once the Skill is uploaded, you use it like a pre-built one: list its `type` and `skill_id` in `container.skills` and include the code execution tool, whose container the Skill runs in. On the API that container is sandboxed, with no network access and no runtime package installation, so check that your Skill works under those limits.